**Q: My reading of the `fix-lint` sample in the create-cowork-plugin templates is that Claude should fix every single thing the linter reports, even if that means restructuring the code. True?**

No, the sample explicitly tells Claude to skip issues that require architectural changes. `fix-lint` is part of the `code-quality` template of the create-cowork-plugin skill in Anthropic's knowledge-work-plugins repository. It starts by running the linter:

```
npm run lint -- --format json 2>&1
```

Claude is told to parse that output and handle issues in three ways. Auto-fixable issues get the fix applied directly. Manual-fix issues are corrected following project conventions. Issues that need architectural changes are left alone. After all fixes, the skill has Claude run the linter again to confirm clean output.